In a planning meeting, an engineer at a furniture retailer proposed "adding MCP" so that Claude could reach the inventory system. Dana, the IT manager who approves new work, wrote the three letters down without knowing what they meant. She worried they named a proprietary format that would need explaining to her director.

The letters stand for Model Context Protocol. It is an open-source standard, not a closed format. In practice, the engineer is proposing to build an MCP server, a piece of software that can connect Claude to an API the company has access to, in this case the inventory API. Dana can describe the proposal to her director in one line: the team would build a server that follows the open-source Model Context Protocol so that Claude can use the inventory API.